The finance chief of a restaurant chain wants to show a landlord's confidential proposal to two staff members, an outside consultant and a sister company. He needs to know whether a normal agreement would allow that sharing.

The permitted-disclosures check in triage-nda, a skill in the Legal plugin of Anthropic's knowledge-work-plugins repository, looks for four rights in a non-disclosure agreement. The receiving party can share with employees who need to know. It can share with contractors, advisors and professional consultants under similar confidentiality obligations. It can share with affiliates, if needed for the business purpose. It can disclose as required by law or regulation.

Under those terms, his staff must need to know, the consultant must be under similar obligations, and sharing with the sister company must be needed for the business purpose. `/triage-nda` screens whether the landlord's draft grants these rights.